# FAQ: setting up a customer's bucket, key and webhooks for Enterprise Frontier Safeguards

These answers are for a platform on Claude Platform that offers Enterprise Frontier Safeguards (EFS) to its own customers.

**I registered a customer's bucket with their user profile ID and got `grant_required`. Can I drop the ID and try again?**
No. Don't retry without the user profile ID. Contact your Anthropic account team.

**The workspace just got its bucket, and Messages API calls return 503 with `storage_not_ready`. What now?**
Send the request again in a minute. Verify the setup before real traffic goes to that workspace.

**Attaching the customer's key failed with `key_profile_mismatch`. Where do I look?**
Read `user_profile_id` on the external key. Java calls the field `userProfileId`, PHP calls it `userProfileID`, and C# and Go use `UserProfileID`. When the value is wrong or absent, you can delete the external key and add the customer's key again, provided that no workspace uses the key.

**We deleted a customer's user profile, and now their bucket's activation is refused. Can we reuse the registration?**
No. Delete it and register the bucket again with the user profile that the customer has now. The new registration needs a new bucket name. Afterward, give the customer the new file and commands from **Finish setup**.

**Registering a webhook endpoint returned 403. Is 404 handled differently?**
Both start in the same place: compare the error with the documented organization webhook errors. Ask your Anthropic account team if none of them explains what you got.